# A conversation about connecting a tunneled MCP server in claude.ai

*An engineer has added a route named `docs` to the company's Claude Enterprise MCP tunnel and talks to the organization's Primary Owner.*

**Engineer:** The route, which maps the name to our internal server, is live. The other half is a custom connector in claude.ai, and that takes an Owner or Primary Owner.

**Owner:** We have a connector for another server on this tunnel. Can't that one cover it?

**Engineer:** No, each MCP server needs one custom connector. The URL is the route name, then the tunnel domain shown on the tunnel's page, then the server's path. Ours is `https://docs.abc123.tunnel.anthropic.com/mcp`. I'm also sending you the authentication settings to choose and the OAuth client ID.

**Owner:** Where do I enter them?

**Engineer:** Open **Organization settings > Connectors** and click **Add** or **Add connector**. Choose the custom connector option, and pick **Web** if it asks for a type. Fill in the URL, check or enter the name, and select the authentication settings.

**Owner:** There's a switch labeled **Tunnel OAuth configuration**.

**Engineer:** Leave it off and click **Add**. The standard steps fit here because our authorization server, which handles sign-in, is outside our network and doesn't block Anthropic. If it were internal, or its source-IP allowlist blocked Anthropic, the steps could differ. With no tunnel route for it, we would set up OAuth sign-in instead. With a route but no split metadata published, we would set the Tunnel OAuth configuration instead.

**Owner:** It's added. How do we know it works?

**Engineer:** I'll test the tunnel with a tool call, which confirms the route.